**Q: Can I take a tool away from Claude mid-chat? I'd delete it from the tools array, but I'm caching that prefix.**

Leave the array alone and use mid-conversation tool changes. This Claude Platform feature lets you offer or withdraw tools partway through a conversation with no edit to the tools array. Because the array is unchanged, the cached prefix (the part of the prompt that prompt caching reuses between requests) stays valid.

It works in both directions. In a booking assistant, you might withdraw the flight search tool once the user has confirmed an itinerary, and offer a seat selection tool at that same point. The set of tools available to Claude shifts while the cached prefix keeps being reused.